**Counting memories gives a number that's too high**

*Hey folks, I count every entry that `memory_stores.memories.list` returns for our Claude Managed Agents store, and the total exceeds the files we actually have. What else is in there?*

Most likely `MemoryPrefix` entries. The list call returns `Memory | MemoryPrefix`, and a `MemoryPrefix` is a directory-like node that appears when listing hierarchically. It has `type: "memory_prefix"` and just a `path`. Branch on `type` before counting an entry or reading memory fields such as `content_size_bytes`. A Python version:

```python
count, total_bytes = 0, 0
for m in client.beta.memory_stores.memories.list(store.id, path_prefix="/"):
    if m.type == "memory":
        count += 1
        total_bytes += m.content_size_bytes
```

The memory store API is in public beta under the `agent-memory-2026-07-22` header, which the SDK supplies.